**Q: Claude Code is terminal-only, right? I spend most of my day in an IDE and on GitHub, so I assumed it wasn't for me.**

That assumption is mistaken. Claude Code, the agentic coding tool from Anthropic, is described as living in the terminal, but the terminal is one of three places where it can be used. The README of anthropics/claude-code puts it this way: "Use it in your terminal, IDE, or tag @claude on Github." So a developer can work with Claude Code from a terminal session, from inside an IDE, or on GitHub by tagging @claude. Both of the environments you spend your day in are on that list.